For HIPAA, Claude's computer use tool has the status eligible. The tool gives Claude screenshot, mouse and keyboard control of a desktop, and the endpoint that this status applies to is the Messages API's `/v1/messages` used with the `computer` toolset or tool. HIPAA is one of two data handling items for the tool. The other is zero data retention, which is also eligible but has restrictions that apply to Covered Models.